A product manager is tired of repeating decisions that were settled days ago, and she finds frequent, lengthy status messages distracting when she is in meetings.

Redesigned Claude projects, in beta in Claude Code since September 17, 2026, address both points. Over time, Claude learns project details and applies them to its work. Anthropic's examples are remembering that the release moved to Friday, why the export was dropped, or who to check in with before touching the billing service. Claude also remembers the user's working and communication style. She can ask it to adjust three things: how often it checks in, how frequently it starts new threads (the sessions that carry out a project's work), and how detailed to make each update. Asking for fewer check-ins and shorter updates would suit her meeting days.